The pia-generation skill in Anthropic's privacy-legal plugin (claude-for-legal repository) gates submission of a DPIA or equivalent impact assessment to a regulator. Claude is told to read `## Who's using this` in the config CLAUDE.md; if the role is Non-lawyer, it must ask whether an attorney has reviewed the document and not proceed without an explicit yes. Without review, it is to generate a 1-page attorney brief: regime and regulator, why the submission is being made, risks identified, residual risk, flagged uncertainty, and three things to ask before filing. It also points to the professional regulator's referral service, such as a US state bar.